A small-business owner wants an AI agent to draft replies to his inbox, but a friend warns him that a stranger's email could hijack it without his noticing. The friend is describing prompt injection. In this kind of attack, malicious actors hide instructions in content such as a web page, an email, a document or a form field. The user may never see them, yet they can redirect the agent to do something the user never requested. Anthropic's August 2026 announcement of Claude in Chrome gives an example close to his case: if Claude has been asked to draft email replies, a hidden instruction in one message could tell it to forward the user's other emails to the attacker instead. Anthropic says any AI agent working in a browser is vulnerable to this, which is why it improved its safeguards before the wider release.